`GET /anthropic/v1/sessions/{session_id}/events/stream` is the Stream Events endpoint of the beta Claude API for Managed Agents on Amazon Bedrock. It delivers the events of one session as server-sent events, and the `session_id` path parameter, a string, selects the session. The endpoint also accepts two optional headers, `anthropic-version` and `anthropic-beta`.

```http
GET /anthropic/v1/sessions/{session_id}/events/stream
```